**Q: When Claude Opus 5.6 refuses and we fall back to Claude Opus 5.5, does the fallback model see the reasoning so far?**

No. Reasoning produced by Claude Opus 5.6 carries over to no other model, and neither a refusal fallback nor a rollback is an exception.

The opposite direction is more generous. Claude Opus 5.6 picks up reasoning from Claude Opus 5.5, Claude Sonnet 5.6, Claude Haiku 5.5 and earlier models in those classes. Among Claude Fable and Claude Mythos models, only Claude Fable 5.2 and Claude Mythos 5.2 qualify.

Keep sending the full history either way. The API drops the thinking blocks that the receiving model can't read and doesn't bill for them.